On her first week at a live-events startup, a junior C++ programmer is told to pull camera frames out of a Windows app built on the Zoom Video SDK. She needs to know the order of calls before writing anything.

The Raw Video Capture example in the partner-built Zoom plugin (Anthropic's knowledge-work-plugins repository) gives three steps. First, call `GetVideoPipe()` on a user and then `subscribe(resolution, delegate)`, where the delegate is her object that receives callbacks. Second, each frame arrives in `onRawDataFrameReceived(YUVRawDataI420*)`. Third, she processes the frame with `GetYBuffer()`, `GetUBuffer()` and `GetVBuffer()`, which return the brightness plane and the two color planes.

```cpp
IZoomVideoSDKRawDataPipe* pipe = user->GetVideoPipe();
pipe->subscribe(ZoomVideoSDKResolution_720P, capture);

// Frames then arrive in the delegate:
void onRawDataFrameReceived(YUVRawDataI420* data) override;
```

Here `capture` is the delegate object.